Enterprise Frontier Safeguards will, Uber's Chief Information Security Officer Philip Martin expects, feed as a data source into AI Detection and Response (ADR), Uber's open-sourced product for real-time telemetry and action in agent harnesses. He stated this expectation in an interview Anthropic published on October 13, 2026. Martin said these two, together with Uber's LLM gateway, make up the company's overall AI security architecture. The gateway builds a perimeter and controls how AI is used within Uber.